**Go service here, plus a few shell scripts using cURL. What replaces `vertex.WithGoogleAuth()` on the Anthropic managed offering?**

Use `googlecloud.NewClient()`. Your cURL requests need three changes: the URL, the headers, and the body. When moving from Claude Models on Google Cloud (Google managed) to Claude Models on Google Cloud (Anthropic managed), these SDK clients change as follows:

| Language | Google managed | Anthropic managed |
|---|---|---|
| Go | `vertex.WithGoogleAuth()` | `googlecloud.NewClient()` |
| C# | `AnthropicVertexClient` | `AnthropicGoogleCloudClient` |
| Java | `VertexBackend` | `GoogleCloudBackend` |
| PHP | `Anthropic\Vertex\Client` | `Anthropic\GoogleCloud\Client` |
| Ruby | `Anthropic::VertexClient` | `Anthropic::GoogleCloudClient` |
| Rust | `vertex::ClientBuilder` | `google_cloud::Client` |

Install the SDK package that provides the new client before changing the code.